The founder of an online candle shop would like to sort her customers into groups and estimate next quarter's sales. She cannot program, she last studied statistics years ago, and she has no free afternoons to learn.

Anthropic addressed this situation in its September 9, 2025 announcement of Claude's file creation feature. The company said file creation "turns projects that normally require programming expertise, statistical knowledge, and hours of effort into minutes of conversation." It named customer segmentation analysis, sales forecasting and budget tracking as uses, and the first two are exactly what she wants. According to Anthropic, Claude handles the technical work and produces the files the user needs. Her part would be to upload the relevant shop data and describe, in conversation, the analysis and forecast she is after.